**App-sent versus calendar-based starts of the Claude Meetings assistant**

The Claude Meetings assistant can be asked into a meeting in two ways: the member's own app sends it, or it joins from the member's calendar. Anthropic's Compliance API labels the first route `session` and the second `scheduled`, with `unspecified` as a further possible value. That label is written to the `start_path` field of each `meeting_assistant_started` record in the `GET /v1/compliance/activities` feed.

```json
{
  "type": "meeting_assistant_started",
  "start_path": "scheduled"
}
```